Claude Tag can answer a Slack request with a built chart or an opened pull request, not just chat text. That is possible because each session has a real environment for reading documents and executing code, driven by the engine behind Claude Code on the web (Anthropic's agent for writing and running code). This temporary environment is the session's ephemeral sandbox, and every Claude Tag session runs in one.